An economist named Daniel studies regional wages. He wants Claude to work through his dataset, check a few papers he plans to cite, and draw figures, but he assumes that science tools are meant for biologists.

Claude Science, a set of plugins and interactive viewers used in Claude chats, offers two sets of plugins during setup at claude.ai/science. The one Daniel needs is **Claude Science: Research and analysis**. It consists of the **Claude Science** plugin, which is for any field of research, and its skills let him analyze data, check papers, and make figures with Claude.

Running an analysis requires this set, so Daniel selects it when he chooses what to add. The second set, **Claude Science: Life sciences**, covers life sciences fields, and he can leave it out.